Reading files within the working directories and running read-only Bash commands don't require approval in Claude Code's Manual mode, so both keep working when permission prompts are replaced by denials. Anything further can be pre-approved through `permissions.allow` rules or a PreToolUse hook, and most, though not all, of the calls approved that way will execute. This is what remains available to Claude under the `dontAsk` permission mode.